Judges at a film festival deliberate in one Slack channel and want to argue about the shortlist among themselves, without Claude joining in. Everywhere else, staff still rely on it. The festival's developer doesn't need to touch the workspace: the Claude Tag API, a beta available only to Claude Enterprise organizations, can switch Claude off for a single channel through the `enabled` setting.

Using the channel's `slch_` ID in Python:

```python
client = anthropic.Anthropic()

channel = client.beta.organization.claude_tag.slack_channels.update(
    "slch_011CZkZmRt4vNq8sHbYw2KdX",
    settings={"enabled": False},
)

print(channel.settings.enabled)
```

Because the request names just one setting, the channel's remaining settings are left as they were. The response is the channel itself, and `channel.settings.enabled` shows the value now stored. In C# and Go, the field is spelled `Enabled`.